**The `/v1/organizations/external_keys` routes, method by method**

`/v1/organizations/external_keys` is the path for an organization's encryption key registrations on Claude Models on Google Cloud (Anthropic managed). Each method and path pair needs a different IAM permission:

```
POST   /v1/organizations/external_keys                    externalKeys.create
GET    /v1/organizations/external_keys                    externalKeys.list
GET    /v1/organizations/external_keys/{external_key_id}  externalKeys.get
POST   /v1/organizations/external_keys/{external_key_id}  externalKeys.update
DELETE /v1/organizations/external_keys/{external_key_id}  externalKeys.delete
```

All five permissions are in `roles/claude.admin`, and the other two predefined roles, Claude User and Claude Viewer, have none of them.